When no member at all should have a particular MCP server's tools, whether they work in Claude Desktop or in the Claude for Microsoft 365 add-in for Excel, PowerPoint, Word, and Outlook, the admin removes that server in the Enterprise Admin Console. This is the organization-wide way to withhold a server. The narrower alternative, for a single group of members, is a server list in that group's permission policy that leaves the server out.